**Building a Resumable Messages resuming request**

In Resumable Messages, a beta feature of the Claude API, a resuming request repeats the original request with two additions. The complete blocks from the paused response go into an assistant message, and the resumption token goes into the `resumption` parameter. Items from `incomplete_content`, the unfinished output of the paused response, stay out of the request. The API replays those incomplete blocks itself when the turn resumes.